**Q: Checking my understanding before a planning meeting: with Dremio Cloud for Claude, our data stays where it is and doesn't get copied somewhere else for querying, correct?**

Yes, that matches what the Dremio Cloud listing in the Claude marketplace claims. Queries sent through Dremio's Model Context Protocol (MCP) server, the component that gives AI agents access to the data, are executed directly on the data in your lakehouse. The listing names Iceberg, Parquet and Delta for that lakehouse data. Its wording is: "Queries are executed directly on data in your lakehouse (Iceberg, Parquet, Delta), with no data duplication or movement." So the claim covers both halves of your question: the data is neither duplicated nor moved in order to run a query.